**Q: If my Claude connector asks customers for their own OAuth client ID and secret, does Anthropic explain to them how to get those, or is that on me?**

That's on you. The form Claude shows for a `custom_connection` connector, where credentials are entered at connection time, links to pages you supply. One tells the customer where to find their server URL, and the other tells them how to get the credentials.

The credentials page must explain how a customer creates an OAuth client for Claude in your product and how they register this redirect URI:

```
https://claude.ai/api/mcp/auth_callback
```